On a company network whose proxy inspects TLS traffic, the Claude Code install can fail until the download trusts that proxy's certificate authority (CA). Checking for proxy or firewall interference is therefore worthwhile whenever a TLS error appears during installation. Such proxies can cause general handshake failures like `curl: (35) TLS connect error`, as well as the certificate errors `SELF_SIGNED_CERT_IN_CHAIN`, `unable to verify the first certificate`, and `unable to get local issuer certificate`.